**Delete Skill Version on Microsoft Foundry**

On Microsoft Foundry, the Claude API's Delete Skill Version endpoint (beta API reference) is called on the Foundry resource's host, `$ANTHROPIC_FOUNDRY_RESOURCE.services.ai.azure.com`, with `/anthropic` in front of the skill version path. Authentication uses the `api-key` header, which holds the Foundry API key.

```bash
curl https://$ANTHROPIC_FOUNDRY_RESOURCE.services.ai.azure.com/anthropic/v1/skills/$SKILL_ID/versions/$VERSION \
    -X DELETE \
    -H 'anthropic-version: 2026-10-21' \
    -H "api-key: $ANTHROPIC_FOUNDRY_API_KEY"
```